A team that sends work to Claude in batches and also builds on Managed Agents needs to know how a declined request becomes visible in each. The same need arises with threads and with compaction. Claude Platform documents the appearance separately for all four features. The event in question is a refusal, and the way it shows in batches, threads, compaction and Managed Agents is covered under Refusal responses.